**So I typed my very first query into the TypeScript MCP client from the tutorial and it's been sitting there for about 20 seconds. Has it hung? Should I kill it?**

Let it run. The first response from the TypeScript client in the Model Context Protocol (MCP) "Build an MCP client" tutorial might take up to 30 seconds, and that is normal. The time passes while the server initializes, Claude processes the query, and tools are executed.

Don't interrupt the process during this initial wait. At 20 seconds you are still inside the expected window for a first reply. Subsequent responses are typically faster.